**Q: Takeaways from the "DRI-ing Your Career" webinar?**

The claude.com listing for "DRI-ing Your Career" (DRI means Directly Responsible Individual), dated October 13, 2026, names three learning goals:

1. Set a career goal that is genuinely in one's control, which the listing calls a "proximate objective," and start planning it with a simple framework.
2. Get more out of feedback by telling what to act on from what to set aside.
3. Spot the signals that it is time to move on.

Jean Hsu and Cate Huston are the featured speakers for this session in the "Guest Lecture: Leadership in Engineering" series, and the views expressed are their own, not Anthropic's.